A sudden surge in traffic to the Claude API used to surface as 529 (`overloaded_error`) errors. Error handling written around that behavior should account for a change Anthropic reported on August 11, 2025: some customers whose usage climbed sharply might see 429 (`rate_limit_error`) errors in similar scenarios. The cause of those 429 responses was the API's acceleration limits.